A data scientist at a logistics firm has read about a forecasting technique and wants to try it on her own shipments. Rebuilding it from the paper's equations would take weeks, so she first asks whether the authors released anything she could run.

Lacuna Research, a connector for Claude built on a knowledge graph of machine learning and AI research, addresses this question. With the connector, Claude can find code repositories, datasets and models that are linked to papers. The Claude marketplace listing names three hosts for those materials: GitHub, Hugging Face and Zenodo.

She gives Claude the paper's DOI, which is one of the accepted lookups along with an arXiv ID or an OpenReview link, and asks what code, data or models are linked to it. The connector's tools need no account.